Priya manages a small engineering team that has used Claude Opus 5.5 and Claude Sonnet 5.5 for several months. During planning she wants to know whether Anthropic has released anything newer that her team should test.

Anthropic announced in its changelog on claude.com that two successors were available: Claude Opus 5.6 and Claude Sonnet 5.6. The announcement described them as smarter models for everyday coding and professional work and said they improve on Opus 5.5 and Sonnet 5.5 in those two areas. For Priya's team, the pairing is direct. Opus 5.6 follows Opus 5.5, and Sonnet 5.6 follows Sonnet 5.5. The improvement in coding and professional work is Anthropic's own description, so she plans a trial on the team's real tickets to see how it shows up in their work.